Marta, a backend developer at a design agency, has two identifiers for the same Slack workspace in her database. One is the `id` of the workspace object from the Claude API, and the other is Slack's own code, which looks like `T0123ABCD`. She is unsure which one to send when asking for the workspace's configured channels.

The beta Claude Tag List Slack Channels endpoint wants Slack's identifier. Its required `slack_workspace_id` query parameter is a string holding the value that appears in a channel object's `slack.workspace_id`, not the workspace object's `id`:

```bash
curl -G https://api.anthropic.com/v1/organizations/claude_tag/slack_channels \
    -H 'anthropic-version: 2026-10-21' \
    -H 'anthropic-beta: experimental-claude-tag-2026-10-21' \
    -H "Authorization: Bearer $ANTHROPIC_API_KEY" \
    -d 'slack_workspace_id=T0123ABCD'
```

The parameter cannot be left out, since every request lists the set-up channels of one workspace.